The **Models** settings in the Enterprise Admin Console must contain at least one full model ID, such as `claude-sonnet-5-5`, when Claude Desktop on 3P uses Claude Models on Google Cloud (Anthropic managed) with in-app Google sign-in, gcloud sign-in or a credentials file. Only the helper script method is exempt. Changing the inference provider clears these settings, so whichever authentication method you use, enter the settings that you still want and update any permission policy that selects models.